**`group_by[]` parameter of Get Artifact Activity**

`group_by[]` is an optional query parameter of the Claude API endpoint `GET /v1/organizations/analytics/artifacts`. It breaks the results out by `product`, `user_id`, `rbac_group_id`, or a combination of them, with at most 100 entries. Under `rbac_group_id` grouping, a user is attributed to every group they held at any point during the requested UTC day, so the grouped rows are not an exclusive partition.

```bash
curl -G https://api.anthropic.com/v1/organizations/analytics/artifacts \
    -H 'anthropic-version: 2026-10-21' \
    -H "Authorization: Bearer $ANTHROPIC_API_KEY" \
    -d 'date=2026-09-01' \
    -d 'group_by[]=product'
```